**`enforceConsoleSignInOrgList` with missing, empty or unreadable values**

`enforceConsoleSignInOrgList` makes Claude Desktop 5.11492.0 or later refuse Claude Console organizations that `forceLoginOrgUUID` doesn't list, so its effect depends on that list:

* `forceLoginOrgUUID` unset or blank: the key limits nothing.
* `forceLoginOrgUUID` set to `[]` or unreadable, with enforcement on: no Claude Console organization is allowed.

If the app can't read the value of `enforceConsoleSignInOrgList` itself, it treats the value as `true`.